Reading a streamed Claude response in Go means visiting each event in turn and making sure the stream gets closed afterward. With the Anthropic Go SDK, closing is arranged first: immediately after `client.Messages.NewStreaming` produces the stream, the code writes `defer stream.Close()`. Events are then walked with `for stream.Next()`, and each one is fetched inside the loop body by `stream.Current()`.

```go
// params is an anthropic.MessageNewParams
stream := client.Messages.NewStreaming(ctx, params)
defer stream.Close()
for stream.Next() {
    event := stream.Current()
    fmt.Println(event)
}
```